The Zoom Apps SDK 5-Minute Preflight Runbook is the file `RUNBOOK.md` in the `zoom-apps-sdk` skill of the partner-built Zoom plugin, in the GitHub repository anthropics/knowledge-work-plugins. It is meant to be used before deep debugging, and it catches common Zoom Apps integration failures quickly. The runbook describes itself as an operational convention that is recommended. It is not a required skill file: the standard entrypoint for an agent skill is `SKILL.md`.